# Worked example: one Claude project, two GitHub repositories

Dana maintains a web front end and the back-end service that it calls, each in its own GitHub repository. She wants Claude to help trace a mismatch between the two.

**Adding both repositories.** Claude's GitHub integration accepts multiple repositories in a single project or chat. In her project, Dana clicks the "+" button in the upper right corner of the project knowledge section, selects "GitHub", finds the front-end repository and picks files in the file browser. She repeats the steps for the back end.

**Staying within the limit.** The repositories have to fit within Claude's context window, the amount of text that Claude can work with at once. Dana selects the request-handling folders from each repository and skips unrelated files.

**A question the sync can't answer.** She asks which pull request renamed a response field. The integration brought in only file names and contents from a specific branch, without pull requests, commit history or other metadata, so that information isn't in the project. Dana looks it up on GitHub and instead asks Claude to compare how the two codebases name the field.

**After a fix lands.** A teammate pushes a correction to the back-end branch. Dana clicks "Sync now", which pulls the latest changes and refreshes all the files and folders she had selected earlier. She then asks Claude to check whether the two sides now agree, and reviews its answer.